Some preferences belong to you rather than to any one repository, such as how you word commit messages, how you format documentation, or how you want code explained. To have Claude Code carry them into every project you work on, write them as personal skills, which are reusable instruction folders, and save them under your home directory in `~/.claude/skills`.